**Local MCP server in Claude Desktop on 3P: which fields launch it?**

A `stdio` entry in `managedMcpServers` uses three. `command` is the absolute path to the server executable on the user's machine, `args` is a string array holding one argument per entry, and `env` is a name-to-value object of environment variables set for the command.

```json
"transport": "stdio",
"command": "/usr/local/bin/wiki-mcp",
"args": ["--mode", "read"],
"env": { "LOG_LEVEL": "info" }
```

The path, arguments and variable are examples. `command` is required unless `platformOverrides`, the per-operating-system settings object, gives a `command` for at least one system. When a bootstrap server delivers these fields, they apply only after the user approves them, unless machine-scoped device management set that server's address or `trustBootstrapDelivery` overrides the default.